"Claude Skills for financial applications" is a Claude Cookbook notebook, published October 15, 2025, that uses the Anthropic Python SDK (2.0.0 or later). Its third use case is an automated reporting pipeline made of three Anthropic-provided Skills run one after another. The Excel Skill (`xlsx`) comes first and analyzes the data with calculations and charts. The PowerPoint Skill (`pptx`) follows and summarizes the insights in a presentation. The PDF Skill (`pdf`) runs last and documents the process in a formal report.